**Store the response first, then decide about the update**

Order matters when an async tool loop on the Claude Messages API chooses whether to leave a progress update unsent. During a hold, when the application has delayed its answer to Claude's `wait` call, the response containing that call hasn't been saved. The record of results in the last message, `last_results` in the sample Python loop, therefore reflects the state before the response. That is why the choice comes after `add_response`. Should `add_results` skip the update, no request is made, and the output is retained.